**Linking a pull request without piling up duplicates**

Seo-yeon maintains a CI job that should attach a link to the relevant Linear issue whenever a pull request changes. The job runs many times per PR, and she worries about filling the issue with repeated links.

In the Linear GraphQL API, as the linear-api skill reference in Anthropic's claude-tag-plugins repository describes it, an attachment links an external URL such as a PR, doc or ticket to an issue:

```graphql
attachmentCreate(input: {issueId, title, subtitle, url, iconUrl, metadata})
```

Because `url` is unique per issue, creating the same one twice updates the attachment, so repeated runs leave one link. A shorter form is `attachmentLinkURL(issueId, url, title)`. Typed links also exist: `attachmentLinkGitHubPR(issueId, url)`, `attachmentLinkGitLabMR`, `attachmentLinkSlack`, `attachmentLinkZendesk` and others. To look attachments up, she uses `attachment(id)` or `attachmentsForURL(url)`.